Marta runs a two-location bakery and is tired of reports that look nothing like her shop's signage. She wants to set the look once and stop thinking about it. In Anthropic's Small Business plugin, published in the GitHub repository anthropics/knowledge-work-plugins, the brand-style skill does this job. It sets and updates the owner's brand look and output preferences, and every page and document the plugin produces then follows them automatically. Marta meets the skill in one of two ways. On first setup it runs inside `smb-onboard`, the plugin's onboarding skill, so her brand is captured while she is getting started. Afterward it works as a standalone skill, so if she changes the bakery's colors next year, she can update them with one sentence.